**`company___user_getHrAttributes` and `company___user_getHrAttributeValues`**

These are the two company tools in the Claude marketplace listing for the Navan plugin, which lets users access and analyze Navan financial and travel data through Claude. Both concern HR attributes:

```
company___user_getHrAttributes
company___user_getHrAttributeValues
```

The first name refers to the attributes themselves and the second to attribute values. No other tool in the Navan listing carries the `company___user_` prefix, and all the rest begin with `expense___`.